**Why Claude Desktop behaves differently after a small profile is deployed**

Suppose WSL sessions, shell commands in Code sessions, or file downloads from an SSH host or WSL start working differently after an administrator pushes a minimal Claude Desktop profile, perhaps one that only sets an update policy or a network proxy. The cause is the managed profile itself. Setting only app-behavior keys keeps the user's local configuration in effect, but any MDM profile or policy for Claude Desktop still alters these behaviors, among others, on the device it reaches.